An MCP (Model Context Protocol) task, the tracked state of a running request, can have several related requests outstanding at once, for example an elicitation and a sampling request. An answer to only one of them is not a reason to change status. SEP-1686, created 2025-10-20 and preserved as history of the experimental tasks feature in the `2025-11-25` specification, recommends holding the task in `input_required` until every pending request is resolved. After the party executing the task has every response it requires, leaving that status is allowed, and `working` is the usual destination.